After a good year, a self-employed electrician wants to see what his Franklin Templeton account holds, get told whether to buy more, and place the order in the same conversation with Claude. The Franklin Templeton Funds and Insights connector, listed in the Claude marketplace, does none of those three things.

It does not access client accounts, holdings or transactions, so it cannot show his balance or past purchases. It does not execute trades, so it cannot place his order. Its content is informational and is not personalized investment advice, so it is not a recommendation fitted to his finances.

The connector works through two read-only tools that reach public material. He can use it to ask about a fund, find available documents and search recent investment research. Checking his account, getting personal advice and trading have to happen somewhere else.